**Fidelity of the memory tool**

The memory tool on the Claude API gives an agent persistent external storage for notes, for example files in `/memories`. It is lossless for whatever gets saved, so written content is preserved as it was stored. Its limit lies in selection: memory is only as good as the agent's judgment about what to save. A detail that the agent never writes down is not in memory for a later session to find.